# Runbook review: restoring Claude Tag after an organization-level block

A team drafted an internal runbook for Claude Tag, the feature that lets Slack users mention Claude. Each draft line is followed by the reviewer's correction.

**Draft:** "For 'Claude Tag has been turned off for your Claude organization', have someone flip the switch."

**Review:** Name the role, the switch, and the test. An Owner turns on **Enable Claude Tag in Slack** at `claude.ai/admin-settings/claude-tag`. A normal reply to a Slack mention shows that the switch was the problem.

**Draft:** "If that fails, revoke the pairing and start over."

**Review:** Revoking irreversibly deletes the workspace's Claude data, so it can't be a reflex. Check which Claude organization the workspace is paired to. Revocation fits when that organization is the wrong one, such as a trial beside the main organization, and an Owner in the wrong organization performs it. If the right organization has the switch on and the message remains, the account team must confirm that Claude Tag is enabled for it.

**Draft:** "If a compliance configuration locks the switch, give up."

**Review:** Check the pairing here too. When the workspace is already paired to the intended organization, ask the account team about creating a separate Claude organization without that configuration, and connect the workspace to it.

**Draft:** "For 'Claude Tag is unavailable because Routines aren't enabled', use the same switch."

**Review:** This one has a different control. An admin opens **Organization settings > Capabilities**, turns on **Scheduled tasks** if it is off, and mentions Claude to confirm a normal reply. The account team takes over if the switch is already on, can't be changed, or doesn't clear the reply.